**Building a dashboard of Claude Code activity**

An organization that wants to measure developer productivity with Claude Code, or feed Claude Code activity into its own custom dashboard, needs usage figures that it can fetch programmatically. The Claude API supplies them as daily aggregates covering the organization's Claude Code users. The endpoint for this job, part of the beta organization API, is named Get Claude Code Usage Report, and its path is `/v1/organizations/usage_report/claude_code`, requested with the GET method.